**Q: We run an agent overnight with the TypeScript Agent SDK and nobody is watching it. If the API is at capacity for a long stretch, the job gives up. I thought 15 retries was a hard ceiling, so are we stuck?**

The ceiling of `15` on `CLAUDE_CODE_MAX_RETRIES` can be lifted. For unattended runs that need to wait through longer outages, set `CLAUDE_CODE_RETRY_WATCHDOG=1`, and Claude Code keeps retrying transient capacity errors:

```typescript
import { query } from "@anthropic-ai/claude-agent-sdk";

const result = query({
  prompt: "Analyze this code",
  options: {
    env: { ...process.env, CLAUDE_CODE_RETRY_WATCHDOG: "1" },
  },
});
```

With `CLAUDE_CODE_RETRY_WATCHDOG` set on Claude Code v2.1.199 or later, the cap doesn't apply, and the default retry count for other transient errors is `300`. The SDK version tracks its bundled Claude Code version, so use the SDK release with the same patch number or a later one.